**How little the follow-up request contains**

A museum audio-guide writer holds each exhibit's script on a Claude API message thread. When a script pauses, the developer's instinct is to resend the system prompt, the tools and the whole history.

With Resumable Messages (beta), the resuming request on a thread is much smaller. It is a continue request from the latest paused response, with empty `messages` and the resumption token, and with `system` and `tools` left out:

```json
{
  "model": "claude-opus-5-6",
  "max_tokens": 32768,
  "messages": [],
  "thread": { "type": "continue", "previous_message_id": "msg_01XFDUDYJgAACzvnptvVoYEL" },
  "resumption": { "type": "enabled", "token": "Er0BCkYIBxgC..." }
}
```

Here `previous_message_id` identifies the latest paused response, and `token` is that response's token. Like every request of the thread, this one carries both the `message-threads-2026-08-12` and `resumption-2026-10-08` beta headers.